"Nobody here has a Console account, so I left that host off," said Hannah, the IT lead at a design agency. Her staff sign in to Claude Code with claude.ai accounts, she had allowed `claude.ai` through the firewall, and sign-in still didn't complete.

The missing entry is `platform.claude.com`. Claude Code uses it for Anthropic Console account authentication, but it serves claude.ai accounts as well. OAuth token exchange, refresh, and revocation, the steps that obtain, renew, and cancel a sign-in token, go to this host for claude.ai accounts. Both Console and claude.ai sign-ins therefore require it.

Hannah adds `platform.claude.com` to the proxy configuration and the firewall rules and keeps it there, since token refresh uses it too. The picture differs on Amazon Bedrock, Google Cloud's Agent Platform, Microsoft Foundry, or a signed-in Claude apps gateway session, where authentication goes to the provider or gateway instead.